Ingrid, a data analyst, built a chart of "artifacts made public this month", and the figure looks far too high. She had counted every `claude_artifact_published` activity from the Claude Compliance API (`GET /v1/compliance/activities`).

That activity records a new version of an artifact, and its meaning depends on where the artifact began. For one created in a chat, it is the action that made the artifact publicly viewable. For one created outside a chat, it is recorded on save, including saves of private artifacts and, for some artifacts, edits to stored content that make no new version.

It is not an exact save counter either. Those edits, and automatic saves made while a person keeps editing, may be recorded periodically for that person instead of once per save. Access changes appear separately as `claude_artifact_sharing_updated`.